**I filter `terminated` threads out of my nightly usage report and add up `list_cost` for the rest. Finished workflow runs look nearly free. Why?**

The filter discards the threads you need. In Claude Managed Agents (beta), `terminated` is the status of an archived thread, and the server archives the threads of a workflow run (the execution of a multi-agent program your agent wrote). The session's thread list includes archived threads, so a finished run can still be totaled. Keep the threads with the run's `workflow_run_id` and add up the token counts in `usage`.

The `list_cost` sum has limits of its own. It leaves out session runtime, and each thread's figure is rounded separately before you add them together.